Every evening a nursing student deletes her browser's stored data by hand, because she has not found where Anthropic's websites let her decide what is shared about her visits. Anthropic offers cookie settings for this, with three ways to control how and when personal data is shared or used:

1. On the main website, anthropic.com, click "Terms and policies > Privacy choices" in the footer.
2. On claude.ai, click "Settings > Help > Your privacy choices" in the overflow menu.
3. In the browser, enable global privacy controls.

If she studies in claude.ai, the second route is the one on the site she already has open. One limit applies to all three: necessary cookies, which provide basic functionality such as authentication, site preferences and security, cannot be refused. Analytics and marketing cookies are the categories that are not necessary to deliver Anthropic's Services.